**Live transcription status values, Zoom Video SDK Windows?**

Two of them, stop and start. The Windows API reference in the partner-built Zoom plugin (anthropics/knowledge-work-plugins) defines the C++ enum as follows:

```cpp
enum ZoomVideoSDKLiveTranscriptionStatus {
    ZoomVideoSDKLiveTranscription_Status_Stop,
    ZoomVideoSDKLiveTranscription_Status_Start
};
```

The type name and the value names are punctuated differently. The type is one unbroken word, `ZoomVideoSDKLiveTranscriptionStatus`, while the values set `Status` off with underscores: `ZoomVideoSDKLiveTranscription_Status_Stop` and `ZoomVideoSDKLiveTranscription_Status_Start`. Stop is listed first and start second, and the enum as listed has no pause or connecting value.